A small recipe-sharing site written in PHP has a settings helper that returns `''` for any value left blank. On the staging server, nobody filled in the key field, because the team expected the client to pick up `ANTHROPIC_API_KEY` from the environment. Requests to the Claude API go out with no credential at all.

The cause is how `Anthropic\Client` reads its arguments in the PHP SDK release for API version `2026-10-21`. Only `null` means "not passed." An empty string counts as a passed credential, and a passed credential stops the environment lookup. As a result, `new Client(apiKey: '')` sends nothing to authenticate with.

Converting a blank setting to `null` restores the lookup:

```php
$key = $configuredKey === '' ? null : $configuredKey;
$client = new Client(apiKey: $key);
```

With `null` there and no other credential argument, the client searches the environment, starting with `ANTHROPIC_API_KEY`.